**Before and after numbers for a served skill version**

A record of a change to the skill version that members get holds two version numbers. The new one is `to_skill_version`, and the earlier one is the optional `from_skill_version`. Identical numbers mean that version was already being served. An unset earlier number means either that no version was served before or that the number was unreadable. The cause appears in `trigger` ("library_publish", "manual", "save", "unspecified"), and `scope` ("organization", "personal", "unspecified") separates the organization's skills from a member's own. In the Claude compliance activity feed, `GET /v1/compliance/activities`, this record is `claude_skill_served_version_updated`.